Something went wrong during provisioning when a piano rental business connected Claude Enterprise to its delivery-scheduling MCP server, and the developer is about to start patching the deployment by hand.

The connection is an MCP tunnel in Claude Enterprise, and Anthropic lists running setup again among the repairs for a tunnel's setup. Revoking an unused CA (certificate authority) is the other repair named with it.

A repeat run of `setup`, the tunnel stack's setup component, has the same network needs as the first. Every run with a setup token connects to `api.anthropic.com` over TCP port 443. If the organization has a Claude IP allowlist, Anthropic checks the egress address when setup runs, and a missing address makes setup fail with 403; an Owner or Primary Owner adds it. A forward proxy that intercepts TLS must pass the `anthropic-beta` header unchanged on those requests.